**Deleting a message batch with anthropic-sdk-typescript**

Deleting a message batch through Anthropic's TypeScript SDK became possible on 2024-12-20, when version 0.34.0 added an endpoint for that purpose. Working with batches of messages had been supported since 2024-10-08, the release date of version 0.29.0 and its message batches API. Versions 0.29.0 through 0.33.0 came after the batches API was introduced but before the delete endpoint was added.